A team can lower effort, move to another Claude model or turn thinking off, see typical and p90 task times improve, and still have a few tasks that run far too long. That outcome is expected on the Claude API, because those levers place no ceiling on the p99 tail. Bounding the worst cases calls for a separate group of levers: limits, retries and hedges.